**A long session gains a capability: what happens to the cache?**

Forty turns into a support chat built on the Claude API, a refund tool becomes relevant. Rewriting the `tools` parameter at that point would alter the start of the prompt prefix, and everything cached for the conversation would be invalidated. That cost is why `tools` normally stays frozen from the first request onward. The beta feature that avoids it is called mid-conversation tool changes: tools are added or removed between turns and the cached prefix survives. It requires `inline-tools-2026-09-15` or `mid-conversation-tool-changes-2026-07-01` as a beta header (only the latter on Bedrock Mantle and Vertex) and a supported model, which excludes Claude Sonnet 5.